**How often Claude Code shows `Plugin directory does not exist`**

`Plugin directory does not exist` is a plugin hook failure that Claude Code displays once per session for each hook event and command. The failure occurs when the directory the session loaded the plugin's hooks from is gone from disk. Because the notice doesn't repeat for the same event and command, a hook that goes quiet has not been confirmed as fixed. Read the output of `/reload-plugins` to see whether the fix took effect.